Before a moderation prompt goes to production on the Claude API, its accuracy needs to be evaluated. Does it let "The main actor really killed it!" through while flagging a real threat? Judgments like these assign content to classes, which makes moderation a classification problem. For that reason, the techniques for checking accuracy can be taken from the classification recipe in the Claude Cookbook.